`renderKPI`, the function that fills KPI cards in the build-dashboard skill of Anthropic's data plugin (knowledge-work-plugins), writes the period-over-period change to one decimal place and follows it with "% vs prior period". A `+` sign is added when the change is zero or greater. The change element's class is set to `kpi-change positive` for a change >= 0 and to `kpi-change negative` in every other case.

```javascript
const sign = pctChange >= 0 ? '+' : '';
changeEl.textContent = `${sign}${pctChange.toFixed(1)}% vs prior period`;
changeEl.className = `kpi-change ${pctChange >= 0 ? 'positive' : 'negative'}`;
```